**Runbook: removing a test user from a Linked billing app**

This runbook covers Linked billing apps in the Claude Platform OAuth beta, where linked organizations pay Anthropic for the Claude API requests an app bills to them. A test user is a person on the app's **Test users** list.

**Before acting**

Removal does more than edit a list. Every connection to the app that the person approved comes to an end. During a change review of a live app, that set can include a connection to a customer's organization, so ask the person which organizations they linked.

Make sure you have the right app open, since each app keeps a separate list. Until an app is live, **Who can link** is fixed at **Test users only**. A person who is off the list is refused at the approval page, and your app receives `access_denied` if they go back to it.

**Steps in the Claude Console**

1. On the app's **Settings** tab, resolve any unsaved edits with **Save changes** or **Discard**. The Console will not remove a saved test user while edits are pending.
2. Take the person's address off the **Test users** list.
3. Click **Remove** when the Console asks. Clicking **Save changes** afterward is unnecessary.

**What to expect afterward**

Within about 10 seconds, typically, new requests that bill the affected organizations stop and are refused with `user_profile_billing_not_authorized`. A request carrying the access token of an ended connection can receive a `401 authentication_error` instead, so watch for both responses.